Now that every HVAC contractor pays for Claude with a credential of their own, the maker of a service-report assistant proposes deleting the company's credential from the back end entirely.

It has to stay. An app using per-customer OAuth access tokens under Linked billing on Claude Platform still sends three kinds of traffic as its operator service account:

- Requests to endpoints a customer token doesn't cover. It works only on `/v1/messages`, `/v1/chat/completions`, `/v1/messages/count_tokens`, and the Models endpoints.
- Requests the company pays for itself, such as its own internal testing.
- Requests using billable code execution, which can't bill a customer.

If the assistant has Claude run code to tally equipment readings and that execution is billable, the request goes as the operator service account. Claude Platform OAuth is a Beta Service and can change.